A backlog for an auto-parts lookup assistant holds twelve tickets, each one a fresh rewrite of the instructions sent to a single Claude model, all meant to shrink the Claude API bill. The first two rewrites helped. The developer wonders whether the other ten deserve a sprint.

They most likely do not. In an eval-driven cost-reduction search, prompt wins come in rounds 1-2, and prompt editing is capped at about 3-4 rounds per model. A round means trying an edited prompt on the eval against the incumbent, the best configuration so far. The cap is counted per model, and the search can end sooner: two consecutive variants that fail to beat the incumbent beyond the noise band also stop it. These figures reflect measured behavior on representative benchmark evals, so the developer should re-measure on his own eval and trim the backlog to one or two more attempts.